**Stopping the denial email**

An admin who declines a member's request for a larger usage credit cap can keep Anthropic from emailing that member about the denial. Doing so takes one boolean in the JSON body:

```json
{"suppress_notification": true}
```

Leaving it out is allowed, and the value then stays `false`. No other body field exists on the `/deny` action for spend limit increase requests in the Claude Enterprise Admin API, a public beta for organizations on Enterprise plans that have turned on usage credits.